To keep things tidy, the developer of an insurance claims intake bot asks the Claude API to explain prompt cache misses on only every tenth request, each time pointing at the request just before it. That earlier request was sent without any opt-in, so the comparisons have nothing to work from.

In cache diagnostics, the `diagnostics` request object is the opt-in. For each request that includes it, the API stores a lightweight fingerprint, made of hashes and token-count estimates and keyed by the response `id`. For requests that omit the object, it stores nothing. A later request that refers to such a response has no stored fingerprint to be compared with.

The object therefore belongs on every turn of the claim conversation: `"previous_message_id": null` on the first turn, and the previous response's `id` on each turn after that.